Deleted session files are the risk when an operator reroutes sandbox-management traffic on a live Kubernetes cluster running self-hosted Claude Managed Agents. Suppose you are preparing an upgrade from 0.16.0 or earlier and want to point that traffic at a different proxy or a different server address. The component involved is the dispatcher, which looks after sandboxes, and it has to be shut down before you touch its proxy or its `ANTHROPIC_BASE_URL`.